`test/sandbox/aws-sigv4.test.ts` is a test file in anthropics/sandbox-runtime, the repository of Anthropic Sandbox Runtime (srt). Its subject is the SigV4 re-signer in the runtime's proxy, where SigV4 stands for AWS Signature Version 4. The file pins the re-signer's behaviour using the fixtures in `test/fixtures/aws-sigv4-suite`, which are a vendored subset of the official `aws-sig-v4-test-suite`. Those fixtures pair raw HTTP requests to sign with the expected outputs of signing them.